**Hi! Half our team calls Claude through Amazon Bedrock and the other half is on Claude Platform on AWS, all inside one AWS account. Will we need two separate links to Anthropic?**

One link is enough. Linking an AWS account to your Anthropic organization in the Verification Portal covers both Amazon Bedrock and Claude Platform on AWS in that account.

Timing matters, though. If you set up Claude Platform on AWS after linking, open the account on the **Linked accounts** page and click **Refresh**, which links its new Claude Platform organization to yours. You can't undo that yourself, so check for reasons to wait first. The button appears only if you linked the account with the standard portal setup steps.

To get Enterprise Frontier Safeguards (EFS) or zero data retention (ZDR) on Amazon Bedrock, start the link from AWS instead.